**One call that reads updates and carries reminders**

To both receive Claude's progress updates and send it short-lived reminders (system messages with `clear_at`), a Python agent needs two betas switched on in the same Claude API request. Progress updates come from `thinking-display-updates-2026-08-18` together with adaptive thinking whose `display` is `"updates"`. The reminders use `mid-conversation-system-clear-at-2026-08-21`. Tool definitions and the conversation go in as `tools` and `messages`. The method that accepts all of this is `client.beta.messages.create`, shown here with the model and token limit from Anthropic's example:

```python
client = anthropic.Anthropic()

response = client.beta.messages.create(
    model="claude-opus-5-6",
    max_tokens=16000,
    tools=tools,
    messages=messages,
    thinking={"type": "adaptive", "display": "updates"},
    betas=[
        "thinking-display-updates-2026-08-18",
        "mid-conversation-system-clear-at-2026-08-21",
    ],
)
```